"We only have two, so there's plenty of room," says a developer at a courier company, looking at the tool-server links listed for his dispatch agent. A colleague on the billing team counts eight on her own screen.

Both are right about what they see, and together they have reached the limit. Claude Platform caps active MCP tunnels at 10 for the whole organization. A tunnel is created in one workspace, a project area within the organization, but the cap is not per workspace. The **MCP tunnels** list in the Claude Console shows only the current workspace's tunnels, and so does the MCP server picker for Claude Managed Agents. His two and her eight make 10, although neither screen shows that total. To know how much room is left, the team has to add up active tunnels across every workspace.